Aisha finally got a territory deck from Claude that her leadership liked, and she has been saving the long prompt in a notes app to paste again next quarter. A skill, which is a saved set of instructions for one task, does this job better. In the chat where she built the deck, she sends:

```text
Save the way we built this deck as a skill named territory-review. It should ask which quarter to cover, use the same Salesforce reports and stage definitions, cite the report and its pull date in every footer, and end with a slide of assumptions.
```

Claude turns the conversation into a repeatable skill with those steps, and Aisha saves it when Claude finishes. If skills are off for her, her notes-app habit is the right fallback: she keeps her first message and reuses it.